The Jackson version check in the Anthropic Java SDK happens at runtime: when the SDK detects an incompatible release of Jackson, its JSON library, it throws an exception. One way to trigger this is to override the default version (2.19.4) in a Maven or Gradle config. Compatible versions are 2.13.4 or higher. Separately, older Jackson versions contain bugs that can affect the SDK. The SDK works around only some of them, and for the rest it expects users to upgrade Jackson.